Reaching an audience with a finished campaign, and importing the assets for it, calls for a Mailchimp account, which the user can either connect or create. This is the sending step set out in the Claude marketplace listing for the Intuit Mailchimp plugin. The listing words it as follows: "Ready to send? Simply connect or create a Mailchimp account to import your assets and reach your audience."